An Anthropic commitment can go toward a partner's product, or it can go toward the Claude usage inside a partner's product, and each case has its own name. Applying the commitment to the product is a Claude Marketplace purchase. Having Anthropic bill the customer's Claude Platform organization directly for the Claude usage is linked billing, an arrangement that leaves the product's own subscription, if it charges one, to be billed separately.